Out of curiosity, an engineer at a vending-machine operator opened a shell in the container where the restocking agent runs its commands. He could connect to any site on the internet. The agent's tools talk only to a telemetry server and a route-planning API.

The container is a self-hosted sandbox for Claude Managed Agents (beta), so its network access is determined by the company's own VPC and firewall rules. Network egress control, meaning control over outbound traffic, is the developer's responsibility. With no restrictions in place, a compromised tool execution can reach arbitrary external hosts.

The fix is to restrict outbound traffic to only the endpoints the tools require, which here means the telemetry server and the routing API. On a cloud platform, tool calls should also run where they cannot reach the worker's cloud credentials or the cloud metadata server.